The next valid bid at an online antiques auction depends on a ladder of increments and a reserve rule. Claude Sonnet 5.5 computes it and returns schema-matching JSON through structured outputs on the Claude API. The format is always right, but the developer wants fewer wrong numbers.

Since the response text holds only JSON, the working out has to happen in the model's thinking. Two changes encourage that, and both need adaptive thinking, the mode in which the model can think before its answer.

The first is a line at the end of the system prompt, which makes Claude Sonnet 5.5 think first more often:

```text
Think the problem through before you answer.
```

The second is raising effort, the main control for how much the model thinks, to `xhigh`. That level gives the highest accuracy on these tasks even without the line, and it uses more output tokens than `high`.